A Claude Tag channel rule, which covers Slack channels by name pattern, accepts an environment only under certain conditions. The environment has to be self-hosted and open to every member of your organization. The pattern has to contain at least one character other than a wildcard, where the wildcards are `*` and `?`, so `*` alone doesn't qualify. If the goal is an environment for all channels that have no rule or setting of their own, set it on the workspace or on the **Slack** page.